The creator of a scheduled deployment (an agent run at set times) on a self-hosted Claude Managed Agents server holds three rights that nobody else has: updating it, unpausing it, and running it manually. An administrator has a different set of rights that applies to every person's scheduled deployments, namely reading, pausing, and archiving them.